**I assumed `MAX_CONCURRENT` limits how many subtasks a Workflow call can contain in the Claude orchestration-mode example. Is that right?**

No, a different constant does that. In the Python example, where the Workflow tool fans subtasks out to parallel subagents, `MAX_CONCURRENT` only bounds how many run simultaneously. The size of one call is capped by `MAX_TOTAL_SUBTASKS`, and `run_workflow` keeps the first entries up to that number:

```python
subtasks = all_subtasks[:MAX_TOTAL_SUBTASKS]
dropped = len(all_subtasks) - len(subtasks)
```

Anything cut is reported. When `dropped` is above zero, the tool output begins with a note stating how many subtasks beyond `MAX_TOTAL_SUBTASKS` were not run and saying to rerun them in a follow-up Workflow call. The cap applies per call, so a session-wide budget is something you would add.